**Stage 0 of the Agent SDK workshop's guided demo**

Stage 0 is the baseline run of the guided demo in Anthropic's `anthropics/agent-sdk-workshop` repository. All three boolean switches in the Python file `config.py` (`ENABLE_TOOLS`, `ENABLE_SUBAGENTS` and `ENABLE_MEMORY`) are off. In this state the agent is just chat with a system prompt. Stages 1, 2 and 3 then each turn on one switch, starting with `ENABLE_TOOLS`.